Tunnel token rotation for a Docker Compose deployment of MCP tunnels on Claude Platform (research preview) comes in two forms. With programmatic access, where the setup component authenticates through Workload Identity Federation, you increment `--token-version` in the `setup` service command and re-run the setup component. Without it, you click **Rotate token** on the tunnel detail page in the Claude Console, which invalidates the current token immediately. Either form finishes inside `mcp-tunnel/` by setting `TUNNEL_TOKEN` to the new value and restarting the cloudflared container:

```bash
docker compose up -d cloudflared
```